June 9, 2027 is the earliest date on which Anthropic may retire the Mythos model that launched on June 9, 2026. The commitment is worded "not sooner than," so it sets a lower bound on the retirement date. The model in question, listed as Active (verification required) and limited to verified organizations, is Claude Mythos 5.